**Error: `clear_at: Extra inputs are not permitted`**

```text
messages.3.clear_at: Extra inputs are not permitted
```

The Claude API returns this error when a message uses `clear_at`, the field for turn-scoped system messages, without the required beta header. Send `mid-conversation-system-clear-at-2026-08-21` in the `anthropic-beta` header to fix it. With the InvokeModel API on Amazon Bedrock (`bedrock-runtime`), the value goes in the `anthropic_beta` array of the request body instead of a header.